Artifact revisions in the Claude Compliance API are tracked with two identifiers. An artifact is a versioned document that the assistant generates or updates in a Claude Enterprise chat, and it can be revised across multiple assistant turns. Every revision keeps the artifact's `id` and receives a new `version_id`, so one `id` may recur in the `artifacts` arrays of several messages from Get chat messages. The artifact content endpoint is called with `version_id`, not `id`.